**Test plan: a Python helper that extracts answers from Claude responses**

A recipe app displays only Claude's final answers. It calls Claude Opus 5.6 through the Messages API with the Python SDK, and it uses thinking, the feature in which Claude reasons before it replies.

```python
def ask(client, prompt):
    response = client.messages.create(
        model="claude-opus-5-6",
        max_tokens=16000,
        thinking={"type": "adaptive"},
        messages=[{"role": "user", "content": prompt}],
    )
    return "".join(
        block.text for block in response.content if block.type == "text"
    )
```

**Test 1: a thinking block comes first.** Build a fixture whose first block is `{"type": "thinking", "thinking": "", "signature": "EosnCkYICxIMMb3LzNrMu..."}` and whose second is a `text` block. The helper must return the second block's text. Position is unreliable, since the first content block isn't always the answer, and that is why `ask` selects on `block.type`.

**Test 2: empty thinking is not a failure.** In that fixture the `thinking` string is empty while the `signature` is filled in. This is the normal result of thinking text being hidden by default, so the helper must not raise an error or retry.

**Test 3: the token limit stays generous.** Assert that the request sends `thinking={"type": "adaptive"}` and `max_tokens=16000`. A later edit that shrinks the limit to the length of a typical answer would overlook that thinking counts toward `max_tokens`; the value needs room for the reasoning and the reply together.

**Out of scope.** No test covers displaying reasoning. By default Claude thinks when a request calls for it and the response omits the text of that thinking. For an app that shows only answers, and whose answer quality and cost are acceptable, that default is the one to keep.